Olu works in finance operations and needs each row of Claude Code activity labeled by the kind of account behind it. His import script treats an empty tier column as bad data and discards those rows.

The Claude Code Usage Report, the beta Claude API endpoint `GET /v1/organizations/usage_report/claude_code`, describes the account with two fields. `customer_type` gives the type of customer account: `"api"` for API customers or `"subscription"` for Pro/Team customers. `subscription_type` is optional and gives the subscription tier for subscription customers, either `"enterprise"` or `"team"`. For API customers it is `null`.

The empty values that Olu was dropping are therefore expected on API customer rows. He labels rows by `customer_type` first, adds the tier from `subscription_type` when one is present, and makes the script accept both a `null` value and an absent field.